**All thinking blocks flagged at once**

Every thinking block in a `claude-fable-5-1` conversation is reported as invalid: in that case, inspect the request's `system` and `tools` first. More generally, the method is to reconstruct the conversation from the moment the earliest flagged block was produced, then diff `system`, `tools`, and `messages` as far as that block's `path`. The Claude API supplies these reports to requests carrying the beta header `thinking-binding-controls-2026-08-01`, as `input_transformations` entries with the reason `prefix_binding_mismatch`.